**Q: Zoom Docs through the Zoom plugin's MCP: same server as meetings?**

No, it is a different one. In the partner-built Zoom plugin for Claude, from the repository anthropics/knowledge-work-plugins, Zoom Docs are exposed through a second bundled MCP server named `zoom-docs-mcp`, hosted at `mcp.zoom.us`. It is purpose-built for creating and retrieving Zoom Docs.

The main Zoom MCP server, at `mcp-us.zoom.us`, handles semantic meeting search, meeting-linked assets and recording resources. The plugin's `zoom-mcp` skill sends Docs-specific MCP work to `zoom-docs-mcp` rather than to that main server. The officially documented tools on the Zoom Docs MCP page are `create_file_with_content` and `get_file_content`.